**Q: I keep describing what I want to Claude in long paragraphs and the results are hit or miss. A coworker said to try "one-shot prompting." What is that?**

It means showing Claude what you want in addition to describing it. You put sample input/output pairs in your prompt, and Claude uses them to guide its responses. The approach goes by the names "one-shot" and "multi-shot" prompting, and it is one of the most effective prompt engineering techniques you can use with Claude, including when you work with Claude through Amazon Bedrock.

Suppose you want tweets labeled as positive or negative. Alongside your instructions, you include a sample tweet and the label you consider correct for it. That pair gives Claude a concrete model of the response you expect.